**Q: I'm new to this. If I run the chronology skill without asking for any special format, what do I get and where does it end up?**

You get the working chronology, the default output of the chronology skill in Anthropic's claude-for-legal litigation-legal plugin. It is a complete, tagged and annotated timeline, meant as the reference document that counsel works from. The skill writes it to this path, where `[slug]` is the matter's identifier:

```
~/.claude/plugins/config/claude-for-legal/litigation-legal/matters/[slug]/chronology.md
```

Two other variants exist, a statement-of-facts chronology and a witness-specific chronology. The skill produces those only on request.